**The quoted delimiter `<<'YAML'`**

`<<'YAML'` opens a heredoc, a block of inline text that the shell passes to a command's stdin. It is a convenient way to hand multiline YAML to `ant`, the Claude API's CLI. The quotes around the delimiter matter, because they disable variable expansion inside the body. This example creates an agent, which is a beta resource:

```bash
ant beta:agents create <<'YAML'
name: Research Agent
model: claude-opus-5-6
system: |
  You are a research assistant. Cite sources for every claim.
tools:
  - type: agent_toolset_20260401
YAML
```